A data analysis task with Claude often begins with a file and ends with one: a dataset goes in, and a cleaned table or a visualization comes out. The code execution tool does the processing in a sandboxed container. Uploading the dataset for analysis and downloading what code execution creates are both jobs of one service, the Files API, where the created files persist until you delete them.